**Q: What gets written down when a variant fails to regenerate?**

Under the design-space-explore skill in Claude for Manufacturing, Claude records the variant as `status: regeneration_failed` and adds a specific `status_detail` naming which feature failed and why, where the CAD tool reports that. The skill's example:

> *"Rib fillets self-intersect at 5.0mm wall thickness with 4 ribs; feature Fillet3 failed to rebuild."*

A vague note such as "failed to regenerate" is considered barely better than omitting the row. Knowing the feature and the reason lets someone decide between two explanations: the design genuinely doesn't work at that extreme, which makes the failure informative, or the failure is an artifact of how the model was built.